Claude Sonnet 5.5 can ignore per-turn reminders that are sent after every tool result in a Claude API tool loop, so applications should not repeat them that way on this model. The caution covers both reminder forms. One is a `role: "system"` message with `clear_at: "next_user_message"`, which renders for a single turn under the beta `mid-conversation-system-clear-at-2026-08-21`. The other is a `text` block placed after the `tool_result` blocks in the same user message.